**Can a deleted memory store or its ID come back on Amazon Bedrock?**

No on both counts. After a memory store is removed through the Claude API on Amazon Bedrock, the removal cannot be reversed, and a different store cannot be given the old `memstore_...` ID. Code that still holds that ID will therefore never find it pointing at another store. This permanence belongs to the beta endpoint Delete a Memory Store, which is invoked as:

```
DELETE /anthropic/v1/memory_stores/{memory_store_id}
```